Timing matters when a Claude Managed Agents (beta) session needs a memory store: the attachment must happen at session-create time. Once the session exists, calling `POST /v1/sessions/{session_id}/resources` (AddResource, or `client.beta.sessions.resources.add` in Python and TypeScript) is not a way to attach one, since that call covers `file` and `github_repository` resources. The resource type with this create-time-only rule is `memory_store`.